After each trial of her team's lead-and-helpers research agent, a product manager asks the same things: what did it answer, how long did it take, how many helpers did it use, and which agent called which tools? The developer has been digging through the raw log to reply.

The Python Claude Cookbook notebook "Multi-agent teams under latency pressure and budgets" (September 18, 2026) includes a reader for this. `print_summary` takes the dict that `run_team` returns:

```python
result = await run_team(QUESTION, latency_budget_seconds=60)
print_summary(result)
```

The header gives the wall-clock seconds, the latency budget if the run had one ("against a 60s budget"), and the number of helpers spawned, followed by the answer. Below come each agent's tool-call counts, lead first, and a `TOTAL` line of task-tool calls. With the `TASK_TOOLS` list empty, as in the notebook's smoke test, that total is 0.